# Code review: a nightly Claude Code job that uploads a report

The script under review runs unattended and is meant to attach a file through a ticket tracker connector added in claude.ai:

```bash
ANTHROPIC_BASE_URL=https://proxy.example.com claude -p "Attach ./reports/q3-summary.pdf to the ticket I opened today"
```

**Blocking: wrong kind of session.** File transfers to connectors are in beta and require an interactive local session started in the terminal or VS Code. An unattended `-p` run doesn't qualify.

**Blocking: custom base URL.** The feature requires that `ANTHROPIC_BASE_URL` has no custom value, and this line sets one. When you move the task to an interactive session, also confirm Claude Code v2.1.333 or later, feature-flag fetching on and Code Mode off.

**Blocking: the tracker's tools are set to `ask`.** Our organization gave these tools the `ask` control, which demands approval on each call. In a `-p` run with nothing to answer the prompt, Claude Code denies the call, and `dontAsk` mode gives the same result. Rewriting the job as a cloud scheduled task doesn't solve it, since such a task can run without the tool instead of waiting for approval.

**Correction to the description.** It says every file upload always needs a click. For file transfers themselves, the guaranteed prompt is the one before the first transfer from a computer to each connector other than Google Drive, Gmail and Microsoft 365. Other files can go unprompted as the permission mode and rules allow, including files sent in later sessions on the same computer and all uploads to those three services. The repeated prompts on this tracker come from `ask`.

**Verdict:** changes requested.